# Runbook: the day an organization turns on HIPAA readiness for the Claude API

Use this runbook when an eligible organization accepts Anthropic's standard Business Associate Agreement (BAA) in the Claude Console, so that it can process protected health information (PHI) through eligible Claude API features.

**Roles needed**

- An organization admin who holds the HIPAA management permission. These admins are the ones who see the **HIPAA compliance** card. Anyone in an eligible organization who can't open the page or find the option should pass the job to an organization admin.
- Acceptance by an authorized legal representative of the organization.

**Stop point.** Confirm which organization you are signed in to. Enablement covers the entire organization, and no administrator can disable it later. General-purpose API work that should stay outside HIPAA readiness needs its own organization.

**Sequence**

1. Open the Data privacy page at `platform.claude.com/data-controls/privacy`.
2. If the address takes you to a different page, stay there, because the card is on that page.
3. If that page has a dropdown menu at the top and no card is visible, select **Organization** from the menu.
4. Download the Business Associate Agreement and the HIPAA Implementation Guide. The Console makes each step available only once the prior document has been downloaded.
5. Note which BAA version you downloaded. The enablement is bound to exactly that version.
6. Accept the agreement. From here the configuration is permanent.

**After acceptance.** The HIPAA readiness controls can take up to an hour to apply, so the organization may not be under them at the moment the agreement is accepted. Allow for that hour when scheduling whatever comes next.